Vibecode helps its customers go from a prompt to a deployed app, and it uses Claude Managed Agents as the default integration for doing so, according to Anthropic's April 8, 2026 announcement. Anthropic described this as powering a new generation of AI-native apps. It also stated that Vibecode's users can now spin up that same infrastructure at least 10x quicker than before.